Hana, a technical writer who also codes, is packaging her first extension for Claude Code. She has two pieces of descriptive content to place: the information that identifies the extension, and the human-readable explanation of how to use it. She isn't sure where either file goes.

The standard Claude Code plugin structure, shown in the plugins README of anthropics/claude-code, gives each a fixed spot. Plugin metadata goes in `plugin.json`, inside a folder named `.claude-plugin` within the plugin's folder. Documentation goes in a `README.md` at the plugin root, not inside `.claude-plugin`:

```
plugin-name/
├── .claude-plugin/
│   └── plugin.json          # Plugin metadata
└── README.md                # Plugin documentation
```

Hana creates `.claude-plugin/plugin.json` for the metadata and writes her usage guide in the top-level `README.md`.